A client that messages a Claude Managed Agents session and connects to its server-sent events (SSE) stream afterward will not receive, on that stream, whatever happened before the connection was open. Earlier events are outside what the stream carries. Reversing the order avoids the gap: in Go, call the beta method `client.Beta.Sessions.Events.StreamEvents`, then deliver the user message with `client.Beta.Sessions.Events.Send`. This ordering is called the stream-first pattern.